**Looking up one Managed Agents session by its ID**

A developer who already holds the ID of a Managed Agents session and wants to read that session back sends an HTTP GET request to the Claude API. The path is `/v1/sessions/` followed by the session ID, written in general form as `GET /v1/sessions/{session_id}`. This operation is called Get Session, and it belongs to the beta part of the Claude API.